An engineer at a freight-tracking startup already watches her backend services in a monitoring dashboard. She wants the Claude calls that summarize shipment delays to appear there too, but nothing from Claude arrives, and she cannot see where the API would learn her dashboard's address.

The missing piece is a destination. The Claude API can emit OpenTelemetry spans (records of each model request and each tool use it runs), and receiving them requires adding one. A destination supplies two things: the OTLP (OpenTelemetry protocol) endpoint of the observability platform, and how to authenticate with that endpoint.

She therefore collects the endpoint address and credentials for it, such as an API key issued by her observability platform. With the admin role in her Claude Console organization, she adds the destination at https://platform.claude.com/settings/opentelemetry.